**Two edits that shut out a cluster's default tokens**

Rejection of default-audience Kubernetes tokens by Anthropic depends on one change in the federation rule and one in the pod spec. The Workload Identity Federation rule has to demand a specific value, for example `https://api.anthropic.com`. The pod then has to request that identical value in its `serviceAccountToken` projection, which puts it in the token's `aud` claim. No Kubernetes rule for the Claude API should go without this requirement. In both places the setting is named `audience`.